A QA team's test-data generator asks Claude Haiku 5.5 for enormous files of made-up customer orders. Because some files need around 200K tokens, the developer requests them in halves and glues the halves together with a fragile script. Nobody needs the files right away.

The splitting comes from the synchronous Messages API, where Claude Haiku 5.5 (`claude-haiku-5-5`) outputs at most 128K tokens. The Message Batches API offers a higher ceiling in beta: up to 300K output tokens, provided the developer sends this beta header:

```
output-300k-2026-03-24
```

Both conditions are required. The 300K limit needs the Message Batches API and the header together, and it isn't offered on synchronous calls. Moving the job brings a saving too, since Batch API requests are 50% off on both input and output.